`NOTHING FOUND` is the status a read subagent returns in the pre-meeting skill of Claude for Financial Advisors when a system was reached, was searched, and holds nothing for the household. The skill counts it as an answer, not a gap. The prep doc states it this way:

```
Nothing found in [system] for [household] — searched [what the read reports it searched]
```

Two responses are ruled out: a "— pending" marker, which says the data is still to come, and a candidate question, which says the read found someone else.